Akbank, a bank in Türkiye, operates under strict local regulations on where its systems and data must reside, as other banks in the country do. Commenting on Claude via AWS AI Factories, Akbank said it sees "significant potential" for Claude running on AWS in its data centers to help teams resolve customer requests faster and better manage risk. It called AWS AI Factories "an important opportunity to build the sovereign infrastructure we need in Türkiye."